The alts-brief skill in Anthropic's Claude for Financial Advisors plugin routes a household's two books differently. The alts book (alternative investments) is a defined route: every alts read goes out. The liquid book becomes a question when Claude's tool search finds tools for more than one of Orion Connect, Envestnet and Addepar. The order is then fixed. The alts reads identify the household first, with any `IDENTITY MISMATCH` settled before anything else. Claude next asks the advisor once which platform is the book of record for the liquid book and IPS target, and dispatches Step 2's read to that platform only.